A regional manager needs a second revenue slide for the western stores and figures the quickest way is to copy the existing slide's file and rename it.

The pptx skill in Anthropic's anthropics/skills repository says never to copy a slide file by hand. Its `add_slide.py` script does every registration a new slide needs and reports what it made, for example `Created ppt/slides/slide17.xml from slide2.xml`. It also works directly on a deck:

```bash
python scripts/add_slide.py deck.pptx slide2.xml -o out.pptx
```

The `-o` flag matters here. Without it, the script rewrites the input deck in place.

One caution applies to this manager's slide in particular. A duplicated slide still references its source's chart, SmartArt and embedded-object parts rather than cloning them. If he changes the chart on the western slide, the chart on the original slide changes too.